While drafting a proposal, an analyst named Wen sees a retirement account balance and cannot tell whether it was printed on a statement, mentioned by the prospect on a call, or worked out by someone.

The analyst handoff template in the prospect-intake skill of Anthropic's Claude for Financial Advisors plugin answers this in its third section, Inferred vs. Read. That table records where each figure (an account, holding or value) came from:

```markdown
| Figure | Source |
|---|---|
| [account/holding/value] | [read off file — cite file] / [from [tool]'s record of the [date] conversation] / [inferred — explain how] |
```

There are three possibilities. A figure read off a file comes with the file cited. A figure from a conversation names the tool holding the record and the conversation's date. An inferred figure comes with an explanation of how it was inferred. Wen looks up the balance there and sees which of the three applies.